**Spreading agent memory so no store fills up**

The 10,000-memory cap in Claude Managed Agents (beta memory stores) is counted per store. Putting user details, shared domain knowledge, and project context into a single general-purpose store makes all of them draw on one allowance. Giving each user a store, and keeping separate stores for domain knowledge and project-specific context, makes it less likely that any of them reaches the cap. This arrangement is the practice of using focused, purpose-built stores.